Mei designs a book club portal with a Zoom meeting embedded in it, and she finds the meeting details more crowded than she likes. She would show the topic, the host and the participants, and drop the rest. Zoom Meeting SDK Web Component View controls this with `customize.meetingInfo`, an array passed to `client.init()` that names the meeting information to display. The Component View skill in the Zoom plugin for Claude shows nine values: `'topic'`, `'host'`, `'mn'`, `'pwd'`, `'telPwd'`, `'invite'`, `'participant'`, `'dc'` and `'enctype'`.

```javascript
await client.init({
  zoomAppRoot: element,
  customize: {
    meetingInfo: ['topic', 'host', 'participant']
  }
});
```

The array sits inside `customize`, next to settings for video and the toolbar.